The fleet-maintenance app at a bike-share company relies on a Claude agent to fix small bugs. A developer wants to change its instructions, but worries that an edit will overwrite the definition that has worked all quarter.

Claude Managed Agents never edits an agent in place. An agent, the stored object that holds the model, system prompt and tools, is immutable per version. An update that changes it produces a new version, and the existing one is left as it was. With the PHP SDK, where these calls sit under the `beta` namespace:

```php
$updatedAgent = $client->beta->agents->update(
    $agent->id,
    version: $agent->version,
    system: 'You are a helpful coding agent. Always write tests.',
);
echo "New version: {$updatedAgent->version}\n";
```

After the call, the new version is found on the returned object, in `$updatedAgent->version`.